**Could someone show me the shape of the code? I have an OpenTelemetry `tracer` object in Ruby and want a session event, sent through the Anthropic SDK, to be recorded beneath a span that I name myself.**

Open a block with your tracer's `in_span` method, pass it the span name, and send the event inside the block:

```ruby
tracer.in_span("summarize_issues") do
  # send the session event here with client.beta.sessions.events.send_
end
```

Here `client` is your `Anthropic::Client`, and `"summarize_issues"` is an example name for your span. The method to call is `client.beta.sessions.events.send_`, which lives under the client's `beta` namespace and ends in an underscore. Because the call happens between `do` and `end`, your span contains the SDK span, and the SDK span contains the Claude API span.